`client.beta.organization` is the accessor through which Anthropic SDKs expose the Admin API, the Claude Platform interface for managing an organization's members, workspaces, API keys and similar resources. Every SDK has it, in releases from August 26, 2026 on. The `ant` CLI, Anthropic's command-line tool, offers the Admin API under the command group `ant beta:organization`.